Nothing appears on screen while you enter a replacement connect token with the command below, and an empty entry writes no file. It is meant for a Claude Enterprise MCP tunnel on Docker Compose, after a leak, and runs in the install's deployment directory. The outer parentheses make it a subshell.

```bash
(
  sudo -v && printf 'Connect token: ' && read -rs TOKEN; echo
  [ -n "$TOKEN" ] && printf %s "$TOKEN" |
    sudo install -m 0400 -o 65532 -g 65532 /dev/stdin data/connect-token &&
    sudo ls -l data/connect-token
)
```

Expect a listing with a nonzero size and the present time. The file that it describes is `data/connect-token`.